Up to 32 bundle IDs can be registered together when an iOS or macOS app is set up to call the Claude API with App Attest, and at least one is needed. They are entered alongside the Apple Developer Team ID, a name, and a billing workspace picked from the **Workspace** dropdown. An admin fills these in at `platform.claude.com/keys/app-integrations` in the Claude Console, and the result is called an app integration.